A developer building a code migration tool in Go asks Claude to rewrite very large source files. After increasing `MaxTokens`, a call to `client.Messages.New()` returns an error without any of the expected waiting:

```
streaming is required for operations that may take longer than 10 minutes
```

The message comes from the Anthropic Go SDK itself, and the request was never sent to the Claude API. For a non-streaming Messages request, the SDK reads `MaxTokens` and estimates how long the response could take. When the estimate passes 10 minutes, it declines to send and returns this error. That explains why the failure appeared right after the output limit was raised.

Searching the network or server side for a cause would lead nowhere. The recommended route for the large rewrites is `client.Messages.NewStreaming()`. A non-zero `option.WithRequestTimeout()` on the client or request also prevents the error.